**Q: I assumed that once you hand Claude a search tool, every factual question triggers a search. Isn't that how it works?**

Not under `tool_choice={"type": "auto"}`, the Claude API setting that lets the model decide whether to call a tool. The Claude Cookbook "Tool choice" notebook (published May 15, 2024) tested two similar questions on Claude Haiku 5.5 (`claude-haiku-5-5`), with a `web_search` tool and a detailed system prompt telling it to search only for queries it could not confidently answer.

Asked "Who won the superbowl in 2022?", the model answered from its own knowledge and made no tool call. Asked "Who won the most recent Super Bowl?", it requested `web_search` with the topic "Super Bowl LX winner February 2026". That result came with the detailed prompt in place. Claude can often be over-eager to call tools in auto mode, so the prompt matters.